**URL for creating an external key config on Claude Platform on AWS?**

Send a POST to this address:

```
https://aws-external-anthropic.$AWS_REGION.api.aws/v1/organizations/external_keys
```

The AWS region is part of the hostname, so `$AWS_REGION` has to be set before the request goes out. The path after the host, `/v1/organizations/external_keys`, is the same one that the beta Create External Key endpoint uses on `api.anthropic.com`. A successful call creates an external key config, a CMEK record owned by your organization that holds the identity and auth coordinates of a KMS provider. Requests to this host are signed with AWS Signature Version 4, and the same region appears in the signing option, `--aws-sigv4 "aws:amz:$AWS_REGION:aws-external-anthropic"`.